**How to ask questions with the Claude Cookbook research agent module (Python)**

The Claude Cookbook recipe "The one-liner research agent", published September 12, 2025, packages a web research agent built on the Python Claude Agent SDK into a reusable module, `research_agent/agent.py`. The module belongs to the recipe, and `send_query()` is its main entry point. The snippets below use top-level `await`, as in a Jupyter notebook.

**1. Import the function and ask a standalone question.**

```python
from research_agent.agent import send_query

result = await send_query("What is the Claude Code SDK? Only do one websearch and be concise")
```

You write no message loop or rendering code, because the module shows the agent's activity while it runs, resets context for a new conversation, and visualizes the result.

**2. Say in the prompt how much searching you want.** The sentence "Only do one websearch and be concise" is part of the question text and is not a function argument. In both recorded runs that used it, the activity log listed exactly one call to `WebSearch`, the SDK's built-in web search tool. The notebook sets `MODEL = "claude-opus-5-5"` during setup, and these `send_query()` calls pass no model argument.

**3. Keep the conversation going when a question depends on the previous one.** Add `continue_conversation=True` to the later call, and the module reuses the same conversation.

```python
result1 = await send_query("What is Anthropic? Only do one websearch and be concise")

result2 = await send_query(
    "What are some of their products?",
    continue_conversation=True,
)
```

The first call opens the topic without the flag. The second carries the flag, since "their" refers to the company discussed in the first exchange.